Fatima maintains an open-source library where reviewers prefer tiny pull requests. She needs to change one timeout value in an old networking file and worries that a loose request like "fix the timeout" leaves room for edits to neighboring code. Her fallback plan is to accept whatever comes back and undo the extras by hand.

Claude Code gives her two simpler ways to keep an edit surgical, meaning limited to exactly what she intends. She can ask for a diff, a listing of the lines to be added and removed, or she can state the scope explicitly with wording such as "only change X." In Claude Code, Claude respects scope when scope is stated, so the boundary needs to be in the prompt.

She combines both approaches, using an `@file` reference to point at the file:

```
In @net/client.go, only change the default timeout value. Show me a diff.
```